**What becomes your job when you host the Managed Agents service**

Claude Managed Agents lets you host its sandboxes alone (self-hosted sandboxes) or the sandboxes plus the service (self-hosted Managed Agents). The second choice adds a server and a database to what you run and secure, and installing each release is up to you. A team that merely wants tools to execute on its own infrastructure can avoid that load with self-hosted sandboxes, where the service stays with Anthropic.

The security model written for self-hosted sandboxes carries over, changed in two respects. First, the duties it gives to Anthropic pass to you, among them securing the server, hosting memory stores, and detecting unusual usage. Second, where it suggests one workspace and environment for each trust boundary, self-hosted Managed Agents requires a separate deployment for each trust level.

Agent-directed code can run in two places, and each needs attention.

*In the worker.* Workers are the programs that execute shell and file tools. The `bash` tool has the same permissions and network access as the worker process, because it is a real shell and the worker does not confine it. Containment depends on the worker's surroundings. The `cma-sandboxes` Helm chart and the Docker Compose stack give each session's worker a dedicated pod or container. A worker you launch yourself should sit in a throwaway container or VM with nothing sensitive inside.

*In the server.* Dynamic workflows are scripts written by agents that run within your server's process, with no sandbox around them. They are enabled by default, which is why a review of how they run belongs in your security work.